**Telling Claude Code your conventions, test commands and off-limits directories**

Every repository has things a newcomer needs to be told: which conventions the team follows, which commands run the tests, and which directories must be left unmodified. In Claude Code, those details belong in a file named `CLAUDE.md`. You do not have to start it from a blank page, because a command creates it for you, and you then add the team-specific details yourself. The command to run is:

```
/init
```